`claude -p` and the Agent SDK run a Claude Code mod's hooks, the JavaScript or TypeScript handlers that respond to events such as tool calls, but they display nothing the mod draws. Remote Control from claude.ai or the mobile app behaves differently. There the hooks run in the session on your machine, and whatever the mod draws shows up in the terminal on that same machine.